**Why the alert for failed calls stays silent**

An engineer on a pest-control advice service set up a pager alert for failed Claude API calls. A customer complains that one question was turned down, yet no alert fired and the call appears in the logs as an ordinary one.

This is how a classifier refusal works on Claude Platform. Some models have safety classifiers, checks that can decline a request. When they do, the decline comes back as a normal response, not as an error. Monitoring that only watches for API errors therefore has nothing to catch.

The engineer needs to handle declines in the code path that processes normal responses, looking at what was returned instead of assuming that the absence of an error means the question was answered. The behavior applies to the models that have these classifiers, which is some models rather than all of them.